Checking how ranking positions change over time is one search engine optimization (SEO) task available in Claude through a marketplace plugin. A user can set up a project, add the keywords and competitors to be tracked, and look through suggested SEO opportunities. The listing for Ubersuggest groups these actions under projects and rank tracking, and its tool list shows `add_project_competitors`, `add_project_keywords`, `create_project` and `get_project`.